**Q: What goes into the parameters when I start up the Zoom Meeting SDK on Windows?**

The example in the Zoom plugin for Claude, part of Anthropic's knowledge-work-plugins repository, fills an `InitParam` structure with five settings. Both the web domain and the support URL point to `https://zoom.us` as wide strings, the language is English, and the log and dump flags are both true. It then passes the structure to `InitSDK`:

```cpp
InitParam initParam;
initParam.strWebDomain = L"https://zoom.us";
initParam.strSupportUrl = L"https://zoom.us";
initParam.emLanguageID = LANGUAGE_English;
initParam.enableLogByDefault = true;
initParam.enableGenerateDump = true;

SDKError err = InitSDK(initParam);
```

If `err` is anything other than `SDKERR_SUCCESS`, the example's `InitializeSDK` function prints "ERROR: InitSDK failed" with the error value and returns false, and the program exits before attempting authentication.